Service accounts, federation issuers and federation rules are the three kinds of object you must be allowed to create before setting up Workload Identity Federation (WIF) with SPIFFE. The permission applies in the Claude Console, for your Anthropic organization. It is a prerequisite for authenticating SPIFFE workloads to the Claude API with JWT-SVIDs, their signed identity tokens, and it holds whether SPIRE or another SPIFFE implementation issues them.